**PHP here. How do I tell Claude Tag where a Slack channel's sessions should execute?**

Use the environment setting, which PHP names `environmentID`. In JSON it's `environment_id`, in Java `environmentId`, and in C# and Go `EnvironmentID`. It accepts two kinds of ID: an active environment's, which has the `env_` prefix, or a self-hosted runner pool's, which has the `ccpool_` prefix. If the pool is a restricted pool, separate rules apply to it.

Validation happens once, when you write the value. Should the environment change later, the Claude Tag API doesn't recheck it, and responses continue to show the stored ID. Access to this beta API is limited to Claude Enterprise organizations.